The Claude Code Base Action is licensed under the MIT License. It is the GitHub Action, referenced in workflows as `anthropics/claude-code-base-action@beta`, that runs Claude Code within GitHub Actions and can be used to build custom workflows on top of Claude Code. Its README states the license and points readers to the project's LICENSE file for details.